A moving company turns customers' room-by-room descriptions into written quotes through the Claude API. Its developer is shortlisting Claude models and has a chart with two columns: how soon each model starts replying and how quickly it writes. The top row looks like the obvious pick.

Those columns are time to first token (TTFT) and output speed, and on their own they can mislead, since a faster model isn't automatically a faster task. The figure that decides the choice is seconds per completed task, here a finished quote, measured on an eval (a set of test inquiries with a quality check). The developer should put output tokens per task next to it. If the quick-starting model writes several times as much per quote, the token column shows why its seconds per task came out worse than the chart promised.